`tasks/get` is the call a client uses to poll a task in Model Context Protocol (MCP) proposal SEP-1686, created 2025-10-20. In that design it also serves to detect task support implicitly, through usage. A client optimistically tries task augmentation on a request, attempts `tasks/get`, and handles any resulting errors to detect that the server lacks task support. It then falls back to handling the direct response. No complex handshake or feature-detection protocol is needed. SEP-1686 is a Final historical record, and the current MCP specification is the authority on present requirements.